`BetaToolRunner` is a beta helper in the Anthropic C# SDK for the Claude API. It runs automatic tool execution loops, meaning the repeated cycle in which the tools Claude requests get executed. The type sits in the `Anthropic.Helpers.Beta` namespace, which also holds the SDK's beta helper utilities. This directive brings it into scope:

```csharp
using Anthropic.Helpers.Beta; // BetaToolRunner
```